Website sign-ins made in the built-in browser during a Code session on the user's computer survived quitting Claude Desktop from v20.10192.0 (2026-12-29) in third-party (3P) deployments, and the user's tasks shared them. HIPAA-ready organizations kept a default that prevented this. Anyone else who wanted to stop it changed the Keep cookies setting to Until quit.